**Approval prompts that appear despite bypassing permissions**

Some Claude Code tool calls request approval, and are denied when nobody is available to answer, even in a mode where that might be unexpected. Likewise, the PowerShell tool questions some additional commands and refuses some of them. Both behaviors were introduced on November 16, 2026, in Claude Code 2.1.326, and both reached sessions running in bypass permissions mode.